With one afternoon to show her team that Claude can operate a desktop, a developer at a kitchen-design company would rather not assemble every piece from nothing. She wants working code to run first and adapt to her cabinet-layout program later.

A complete Docker-based reference implementation of the computer use tool exists for that start. It is in the `computer-use-demo` directory of the `anthropics/claude-quickstarts` repository on GitHub:

```
https://github.com/anthropics/claude-quickstarts/tree/main/computer-use-demo
```

The computer use tool gives Claude screenshot capabilities and mouse and keyboard control, and the developer's application runs every call in an environment that the developer controls. A complete implementation spares her from building that side before the first demonstration. While it runs, she should review and verify Claude's actions and logs, since jailbreaks and prompt injection can affect computer use, including through instructions embedded in webpages or images.